**Q: Sorry, beginner here. I know the name of a plugin my company published. Is the name enough to put it on a Claude Tag Bundle?**

You need the plugin's ID, a string that starts with `plugin_`. For plugins your own organization published, list plugins with the Plugins API, filter by `owner_type=organization`, and take the `id` of the one you want. Your Enterprise Admin API key needs the `read:plugins` scope for that lookup.

Having the ID doesn't guarantee success. The Claude Tag API refuses to add a plugin to a Bundle (the object that gives Claude tools in Slack) if it doesn't meet the conditions for adding plugins. That API is in beta and limited to Claude Enterprise organizations.